**Letting a clinic scheduler take a second question**

Receptionists at a veterinary clinic use a Python assistant to check appointment slots. After each answer, the developer wipes the conversation and pastes a hand-written recap into the next prompt, assuming that Claude's earlier reasoning has to be carried over manually.

The recap is unnecessary. The assistant runs on the Claude API with adaptive thinking and a tool loop that appends every response whole to a `messages` list. That list already holds the earlier thinking blocks, the content blocks with Claude's reasoning. A follow-up is another user message on the same list, run through the same loop, and no other code changes.

```python
messages = []  # one list for the whole conversation

def ask(question):
    messages.append({"role": "user", "content": question})
    run_tool_loop()  # your loop: calls claude-opus-5-6, appends each response whole

ask("Is Dr. Ito free on Tuesday morning?")
ask("What about Wednesday?")
```

Keep the earlier entries exactly as they are and only append.